**Can you walk me through a concrete case of what a Claude Cowork plugin would change day to day?**

Anthropic's Claude Cowork product guide offers a hypothetical "Renewal prep" plugin for someone running customer success. Each renewal call needs the same preparation: pull the account from Salesforce, check recent Zendesk tickets, skim the last three Gong calls, and put a briefing in a Google Doc. With no plugin, you explain that sequence to Claude every time. With the plugin installed, you type a slash command followed by the account name:

```
/prep-renewal Acme Corp
```

Claude then runs the whole chain. The connectors (app integrations) are already wired up, the format is already defined, and the briefing lands in the right folder.